A paralegal wrote a set of instructions that teaches Claude her firm's intake routine, and she wants to know whether Anthropic offers any way to check that those instructions keep doing their job. On March 3, 2026, Anthropic announced enhancements to skill-creator, its tool for people who author Agent Skills. With the update, skill-creator helps an author write evals, which are tests that check Claude does what is expected for a given prompt. It also helps the author run benchmarks, catch regressions in quality, and improve the description that affects when a skill triggers. The stated purpose is to let authors verify that their skills work and keep them working as models evolve, so the paralegal can test her routine directly.